One Monday, several mobile developers open Claude Code and see a security approval dialog they hadn't seen before. They message the help desk, where a support technician named Sam tries to work out what changed. The platform team had just edited the Claude apps gateway configuration to collect usage data.

The dialog is expected. Client telemetry through Claude apps gateway is off by default. Configuring `telemetry.forward_to`, the list of destinations to which the gateway relays OpenTelemetry (OTLP) traffic, turns it on for connected developers. With that key set alongside `listen.public_url`, the gateway pushes OTEL exporter settings to clients, and each interactive Claude Code client shows a security approval dialog for those pushed settings.

Sam can tell the developers that the dialog comes from the newly pushed telemetry settings, and that destinations receive metrics only unless logs and traces are configured too.